Migrating code to Claude Opus 4.7 can touch model references, thinking settings, parameters, beta headers, and effort level. JetBrains described help for each: references get updated, manual thinking settings move to adaptive thinking, outdated parameters and beta headers are cleaned up, and the right effort level is suggested inline. The tool JetBrains said can do this is the Claude API skill, Anthropic's claude-api skill.